**Self-test cards: the Files API in the Anthropic Rust SDK**

Cover each answer, recall it, then compare.

**Card 1.** A PDF exists only as `bytes` in memory. What builds the `Upload` value for it?

`Upload::from_bytes`, which takes the bytes and then a filename, followed by the media type:

```rust
Upload::from_bytes(bytes, "report.pdf").content_type("application/pdf")
```

**Card 2.** An uploaded file is a photograph, and its ID must go into a message. Is `DocumentBlockParam::from_file_id` the right constructor?

It is not. That one serves documents such as PDFs. An image is referenced with `ImageBlockParam::from_file_id`.

**Card 3.** A user message named `question` already holds a document reference and a prompt. Which two lines send it to `claude-opus-5-6` and print the reply?

```rust
let params = MessageCreateParams::new("claude-opus-5-6", [question], 16000);
println!("{}", client.messages().create(params).await?.text());
```

Note that `question` goes inside an array.

**Card 4.** How many times does `.await?` appear when a file that Claude created is saved locally?

Twice, once for fetching by ID and once for writing to disk, since either step can fail:

```rust
client.files().download(file_id).await?.save_to(path).await?;
```

**Card 5.** A local file already exists at `path` when the line from card 4 runs. What becomes of it?

It is overwritten.

**Card 6.** Given that behavior, where should `path` come from?

From the developer. The program decides on the destination, and the downloaded file's own name is never used for it.